# Real Glean and Glean-compatible backends compared

The enterprise-search skill in Anthropic's claude-tag-plugins repository calls the Glean Client REST API, which may be served by real Glean or by a Glean-compatible backend. The skill's API reference records where the two behave differently.

| Situation | Real Glean | Compatible backends |
|---|---|---|
| Successful `/rest/api/v1/feedback` call | `200` with an empty body | `{"status": "ok", "recorded": N}` |
| `400` for a malformed request | Body usually empty or unstructured | May return `{"detail": "..."}` |
| Name of a source | Real Glean's datasource name | May use a different name |

**Feedback.** The bodies differ, but the rule is shared: a 2xx status means the feedback was recorded.

**Malformed requests.** A `400` points to something like a bad cursor (the pagination token) or a missing required field, whichever server answers.

**Structured errors.** Real Glean has one structured error body, the `ErrorInfo` object, returned for `403` and `422` on `/search`:

```json
{"errorMessages": [{"source": "...", "errorMessage": "..."}]}
```

Its other 4xx responses, and every `/getdocuments` error, have no published body schema and may arrive empty or as plain text. The `{"detail": "..."}` shape that compatible backends sometimes send is a convention of those backends and is not part of Glean's spec.

**Datasources.** A datasource is the source app that a document comes from. Backends may expose extra internal datasource names for wikis, ticketing or people directories, and may label a source differently than real Glean does. When a datasource filter returns nothing, the reference says to run the search again without it.